**Which log text to look for after a proxy change**

A network team has just put a Claude Enterprise MCP tunnel behind the company's HTTP forward proxy, and the operator wants evidence that the tunnel still authenticates. That evidence is in the log of the tunnel client, a tunnel stack component that connects to Anthropic. When Anthropic accepts the connect token, the log shows it, and the string to search for is `relay authenticated`. Finding it does not prove that the proxy is in use, because a client connecting directly also passes; the `doctor` command checks that.